After an attorney approves several changes to the team's contract positions, a contracts manager wants to open the updated rules and read them. He does not know where on the machine those approved changes end up.

In the Commercial Counsel plugin (`commercial-legal`) from Anthropic's anthropics/claude-for-legal repository, approved playbook changes go into the practice profile, the file that the plugin's cold-start interview first writes to record how the team works. The `review-proposals` skill, which steps through pending proposals from the playbook-monitor agent, applies approved changes to this path:

```
~/.claude/plugins/config/claude-for-legal/commercial-legal/CLAUDE.md
```

That is the file to open. Under the skill's instructions, it is written to only after the attorney has seen the exact diff and explicitly confirmed it, and rejected or deferred proposals leave it unmodified.